**What's the standard way to get input data such as `data.csv` in front of an agent in a Claude Managed Agents session? I'm on Node with TypeScript.**

It takes an upload followed by a mount. First send the local file with `client.beta.files.upload`, which returns an object with an `id`. Then list that ID under `resources` when you create the session, choosing a `mount_path` for the file.

```typescript
import fs from "fs";

const file = await client.beta.files.upload({
  file: fs.createReadStream("data.csv"),
});

const session = await client.beta.sessions.create({
  agent: { type: "agent", id: agent.id, version: agent.version },
  environment_id: environment.id,
  async_tools: { type: "enabled" },
  resources: [{ type: "file", file_id: file.id, mount_path: "/data.csv" }],
});
```

The order matters because the resource entry needs `file.id`. Both calls sit in the SDK's beta namespace, and `agent` and `environment` are objects you created earlier.